Reading an incoming custom command in a Zoom Video SDK Web session, and finding out who sent it, both happen through one payload object. The content is the string `payload.text`, and the sender's user ID is the number `payload.senderId`. As documented in the Zoom plugin of Anthropic's knowledge-work-plugins repository, the payload comes with the event `command-channel-message`, raised each time another participant's command is received.

```javascript
client.on('command-channel-message', (payload) => {
    // payload.text: string - the command message content
    // payload.senderId: number - user ID of the sender
});
```